**Q: Claude Code is telling me that auto mode's built-in safety check ends by a certain date. My teammate has never seen this. What is it about?**

The notice relates to server-side classifier review, and it depends on the version. From Claude Code v2.1.348, either of these messages can appear, with a real date in place of `<date>`:

- `Auto mode's built-in safety check ends by <date>`
- `Starting <date>, auto mode will require server-side safety checks`

Compare versions with your teammate first, since these messages are listed only from v2.1.348 onward. For the details, follow the link from the Claude Code error reference to the topic titled "Server-side classifier review".